Seven components, six skills plus a single scheduled agent, make up one regulatory monitoring plugin in the Claude marketplace. Setup and later changes are handled by `cold-start-interview` and `customize`. Comment periods and policy gaps are covered by `comments`, `gaps` and the shared reference skill `gap-surfacer`, while `matter-workspace` manages matters. The scheduled agent is `reg-change-monitor`. Together they form the Regulatory Legal plugin for Claude.